# Rollout checklist for platform administrators: Claude Code 2.1.300

Administrators who manage Claude Code for a team can use this list to review the provider, gateway and monitoring changes released on October 14, 2026 in version 2.1.300.

- [ ] **Advisor on Claude Platform on AWS.** `/advisor` arrived on this platform with no advisor selected. One ran only after being chosen with `/advisor`, the `advisorModel` setting or the `--advisor` flag. To turn the feature off, set:

```bash
export CLAUDE_CODE_DISABLE_ADVISOR_TOOL=1
```

- [ ] **Gateway policy keys.** Review every `desktop:` policy key. When one was a key that Claude Desktop cannot use from a gateway, `claude gateway` named it and stopped at start, where it used to start with a warning.
- [ ] **Desktop managed settings.** Check `forceLoginGatewayUrl`. If it named an Anthropic-operated gateway serving the session's hostname, Claude Desktop's Code tab applied managed settings. Confirm that this gateway is reachable when the session starts, because that is required.
- [ ] **Host-managed provider sessions.** With `CLAUDE_CODE_PROVIDER_MANAGED_BY_HOST`, variables in settings for CA bundles, tool proxies, git TLS and git config, such as `SSL_CERT_FILE`, were ignored. Under Claude Desktop this covered project settings only.
- [ ] **Telemetry dashboards.** The OpenTelemetry `api_request` event began separating cache writes by lifetime into `cache_creation_5m_tokens` and `cache_creation_1h_tokens`. Trace spans gained GenAI semantic-convention attributes, among them `gen_ai.tool.name`, `gen_ai.provider.name`, `gen_ai.conversation.id` and `error.type`.